**How to write and edit a multiline prompt in Claude Code**

Claude Code offers several ways to add a line break to the interactive prompt, and the right one depends on your terminal.

**Add a new line**

| Method | Where it works |
| :- | :- |
| `\` followed by `Enter` | All terminals |
| `Ctrl+J` | Any terminal, with no configuration |
| `Shift+Enter` | Natively in iTerm2, WezTerm, Ghostty, Kitty, Warp, and Windows Terminal 1.25 or later |
| `Option+Enter` | macOS, after enabling Option as Meta |

If you move between machines or don't know how a terminal is set up, use `Ctrl+J` or the backslash method. Code blocks and logs need none of these keys, because you can paste them directly into the prompt.

**Move within a line**

Press `Ctrl+A` to reach the start of the current line and `Ctrl+E` to reach its end. When the prompt holds several lines, both keys act on the current logical line rather than on the prompt as a whole.

**Remove part of a line**

Press `Ctrl+K` to delete everything from the cursor to the end of the line. Press `Ctrl+U` to delete everything from the cursor back to the line start. Each key stores the deleted text for pasting.

**Clear several lines**

Press `Ctrl+U` repeatedly. In multiline input, the repeated presses clear across lines. Mac users may already be using this shortcut under another name, since terminal emulators including iTerm2 and Terminal.app map `Cmd+Backspace` to `Ctrl+U`.